Two limits govern the size of an IP allowlist, the beta list of trusted IP ranges that a Claude Platform or Claude Enterprise organization uses to restrict covered requests. The first is the number of entries, which tops out at 1,000. The second is the breadth of any CIDR range: an IPv4 range can be no broader than `/8`, and an IPv6 range can be no broader than `/32`. The range `2001:db8::/32` sits exactly at the IPv6 limit, while `203.0.113.0/24` is well inside the IPv4 one.